`AnimalUnionParam` is an illustrative type that models how request unions work in the Anthropic Go SDK, and `anthropic.ToolUnionParam` is a real one. Each has a field per variant, prefixed with `Of`. You build the union by setting the field of the variant you want. Only one of those fields can be non-zero, and it is the one serialized.

```go
animal := AnimalUnionParam{OfCat: &Cat{Name: "Whiskers"}}

tool := anthropic.ToolUnionParam{
	OfBashTool20250124: &anthropic.ToolBash20250124Param{
		Type: "bash_20250124",
		Name: "bash",
	},
}
```